**Q: Is `sandbox.enableWeakerNetworkIsolation` still the setting to use in Claude Code's sandbox config?**

It was deprecated. Claude Code 2.1.359, dated January 5, 2027, deprecated `sandbox.enableWeakerNetworkIsolation` in favor of a different setting: put `com.apple.trustd.agent` in `sandbox.network.allowMachLookup`. Deprecated did not mean removed. In that release, setting the old option to `true` still worked, and so did a `false` value set through managed settings. For new configuration, use the replacement by adding `com.apple.trustd.agent` to `sandbox.network.allowMachLookup`, and move existing `true` values over to it when you next edit those settings.